**Managing blockchain infrastructure from inside Claude**

A team that wants to handle enterprise blockchain infrastructure from within Claude can find a plugin for that purpose in the Claude marketplace. Its listing says the management work arrives through a single connector, and it sums up the offer with the line "Manage blockchain infrastructure right in Claude." The plugin carrying that tagline is QuickNode, whose page sits at claude.com/marketplace/plugins/quicknode.